Marcus leads a customer support team. A message lands in his queue from a former subscriber who wants the company to forget him entirely, and Marcus needs to start a first-line response.

With the privacy-legal plugin from Anthropic's claude-for-legal repository, he runs the dsar-response skill, following the command with the pasted request email or a description of the request:

```
/privacy-legal:dsar-response
[paste the request email]
```

The skill is meant for the moment a Data Subject Access Request (DSAR) comes in, or when a user pastes an access, deletion, portability or correction request. Its description also lists everyday phrases that signal it applies: "DSAR came in", "access request", "right to be forgotten" and "someone wants their data". Before pasting, Marcus should redact anything he doesn't need, since the request contains the person's personal information.